Chloe built a script that shortens long file paths in what Claude Code shows her. It works on Claude's sentences, yet test output and her own prompts keep the full paths, and she can't find a filter to limit when it runs.

All of this is how the `MessageDisplay` hook event behaves. It receives assistant message text only, so tool results and the text she types render unchanged. The event doesn't support matchers: it fires for every assistant message that streams text. Messages with no text, such as tool-call-only responses, don't trigger it. Her settings entry has no `matcher`:

```json
{
  "hooks": {
    "MessageDisplay": [
      {
        "hooks": [
          { "type": "command", "command": "${CLAUDE_PROJECT_DIR}/.claude/hooks/shorten-paths.sh", "args": [] }
        ]
      }
    ]
  }
}
```

Any filtering belongs inside the script, which omits `displayContent` to display the original text.